The break map is a table in the Evals section of the `PLAN.md` template in Anthropic's single-agent-loop-kit. It records which eval tasks would notice each kind of break, using these columns:

```markdown
| What could break | Tasks that would notice | Gap, and the task to add |
```

Its seven rows are dropped handoff, lost rule, shortcut, wrong pick, unwanted write, lost thread and unhappy path. Where the entry reads "none", the template treats that as a gap to raise.